**`/eval-builder` in Claude Code**

`/eval-builder` is a Claude Code slash command that arrived in version 2.1.347 on December 14, 2026, as a beta feature on paid Claude plans. It tests the `/code-review` command against pull requests you made in the past. With it, you can see whether a change to your `REVIEW.md` file helps the reviews that `/code-review` produces.

```
/eval-builder
```